**`md5` and `size_bytes` in Claude API artifact metadata**

`md5` and `size_bytes` are two fields in the response of the Claude API compliance endpoint `GET /v1/compliance/apps/artifacts/{artifact_version_id}`. Both are computed over the UTF-8 encoding of the artifact's text, which is the text served by the sibling `/content` endpoint. Because of this, a DLP (data loss prevention) consumer can deduplicate artifacts or match them against hashes without downloading every artifact.